**Q: What does `business-pulse` do, and which accounting systems can it pull cash from?**

`business-pulse` is a skill in the Claude for Small Business plugin that produces a one-page, cross-functional business snapshot for owners of small and midsize businesses (SMBs). The cash position comes from the ledger, which can be MYOB, NetSuite, QuickBooks, Xero, or Zoho Books. The snapshot also shows the sales trend, drawn from PayPal, Square, or Stripe.